The Binder Gauntlet skill (anthropics/life-sciences) specifies how Claude reports an HLA class II scan of a designed binder. After 15-mer peptides are scanned against a reference DRB1 panel with an installed binding predictor, the result is given as predicted strong-binder density per 100 residues. Claude places that figure beside the same number for reference proteins, which must have been run identically.